`betas` is the list of beta headers passed to `client.beta.messages.create` in the Claude Python SDK. When a request sets `thinking.block_binding.prefix_mismatch_behavior`, which decides what happens to a sent-back thinking block that no longer matches its conversation, the list must contain `thinking-binding-controls-2026-08-01`. If the request also uses compaction, where the API summarizes older messages, `compact-2026-09-04` goes in beside it.

```python
response = client.beta.messages.create(
    model="claude-fable-5-1",
    max_tokens=8192,
    betas=["compact-2026-09-04", "thinking-binding-controls-2026-08-01"],
    thinking={"type": "adaptive", "block_binding": {"prefix_mismatch_behavior": "error"}},
    messages=history,
)
```